**Q: I heard the customer reference questions in dd-meeting-prep include one about reacting to a price hike. Is that true?**

Yes. For a customer reference call, the dd-meeting-prep skill in the private-equity plugin of Anthropic's anthropics/financial-services repository closes its suggested list with "If they raised prices 10-20%, how would you react?" The questions before it ask how the customer found the company and why it chose that company, and what alternatives the customer evaluated. They go on to what the company does well and where it could improve. One more line deals with retention, asking how likely the customer is to renew or expand and what would change that.